**Predict the behavior: a two-request Python script**

Read this Python SDK program for the Claude Messages API, then answer before checking. It uses adaptive thinking, in which Claude decides how much to reason before replying.

```python
client = anthropic.Anthropic()

messages = [{"role": "user", "content": "Plan a 3-day bike route of 240 km."}]

first = client.messages.create(
    model="claude-opus-5-6",
    max_tokens=16000,
    thinking={"type": "adaptive"},
    messages=messages,
)

messages.append({"role": "assistant", "content": first.content})
messages.append({"role": "user", "content": "Make it 4 days instead."})

second = client.messages.create(
    model="claude-opus-5-6",
    max_tokens=16000,
    thinking={"type": "adaptive"},
    messages=messages,
)

for block in second.content:
    if block.type == "text":
        print(block.text)
```

**Why is all of `first.content` appended, and not just the text?** It includes the thinking blocks, and sending those back is how Claude Opus 5.6 keeps its earlier reasoning for the second request.

**A thinking block in `first.content` has empty text. May it be removed?** No. Thinking blocks go back unchanged, empty ones included. If this script later gained tools, the blocks would be required whenever tool results are returned.

**What would make the reasoning readable?** Add `display` within the `thinking` object: `thinking={"type": "adaptive", "display": "summarized"}`. Each thinking block then holds a summary, useful for showing users the reasoning or for debugging the prompt. The loop would print `block.thinking` when `block.type` is `"thinking"` and continue printing `block.text` for `"text"` blocks.

**Does that change raise the price?** It does not. The script already pays for its thinking as output tokens although it never displays any, and the summary leaves the cost where it was.